Credits are in place and seats are handed out, but nobody in Sofia's Claude for Government organization can send a message. She owns the organization and is about to request more seats in case that helps.

More seats won't fix it if the **Readiness** page (**Settings > Readiness** in the organization admin portal) shows **Assign a model to your seat tier** as unfinished. That check means no seat tier in the organization meets two conditions together: it allows a usable model, and its usage limits are high enough for one request. In that state nobody can send a message, regardless of credits or seats. Sofia clears the check on the **Seat tiers** page, by adding a model to a tier or by raising the tier's limits. For a tier that she can't edit, Anthropic clears it.